Most production RAG systems, and especially those with heavy query volume and tight budgets, can stop at one technique according to the Claude Cookbook's contextual retrieval guide (September 13, 2024). Going further with hybrid search or reranking buys another 2-3 percentage points of precision, but only for those who can afford the added infrastructure or per-query costs. The best performance for the money, at 92% Pass@10 (the right chunk within the first 10 results), comes from contextual embeddings on their own.